In the floor view of Claude for Manufacturing's daily-production-report skill, a schematic that colours machines by OEE (overall equipment effectiveness), a machine that is currently down is always shown as poor, whatever its OEE for the day. It is printed as *down since* its start time, for example "down since 02:20", and never with a zero duration such as "down 0 min". The rule keeps a down machine from being coloured green because the day's average was fine.